**Q: If I run a big analysis with Rippit today and open a new chat with Claude next week, the results should still be there, correct? I'd hate to redo it all.**

Yes, that is how Rippit is described as working. The Rippit plugin for Claude saves its results as tables, and those tables persist across sessions. Returning to saved tables in later sessions is one of the capabilities that Rippit's marketplace listing names for Claude. The persistence comes from Rippit storing the tables on its data platform, so a later chat can go back to a table that an earlier chat produced. The listing describes the effect as analysis that "builds over time instead of starting over in each chat."